# How to list a Managed Agents session's events on the Claude API

A session in the Claude Managed Agents beta accumulates events: messages from the user, replies from the agent, tool calls, status changes and more. The List Events endpoint returns them. Its route is `GET /v1/sessions/{session_id}/events`, and the session ID is the only path parameter.

**Step 1. Set two environment variables.** `SESSION_ID` holds the ID of the session to inspect, and `ANTHROPIC_API_KEY` holds your API key.

**Step 2. Build the URL.** On the Claude API, the host is `api.anthropic.com`, so the full address is `https://api.anthropic.com/v1/sessions/$SESSION_ID/events`.

**Step 3. Send the request with curl.**

```bash
curl https://api.anthropic.com/v1/sessions/$SESSION_ID/events \
    -H 'anthropic-version: 2026-10-21' \
    -H 'anthropic-beta: managed-agents-2026-04-01' \
    -H "Authorization: Bearer $ANTHROPIC_API_KEY"
```

Three headers accompany the call. The first names the API version, and the second names the Managed Agents beta. The third carries the credential: the API key travels as a bearer token, written as the word `Bearer` followed by the key in the `Authorization` header. That header is wrapped in double quotes so that the shell substitutes the variable, while the two fixed headers use single quotes.

**Step 4. Read the result.** A 200 response is a JSON object, not a bare array. The events sit in its `data` array, one object per event, and `next_page` holds a pagination cursor, a string that marks where the following page begins. A cursor looks like `"page_MjAyNS0wNS0xNFQwMDowMDowMFo="`.

Results are sorted by each event's `processed_at` timestamp. The default order is `asc`, which is chronological, so the earliest event comes first in `data`.